**Q: I heard about half of Smartsheet's staff were using Claude within a few weeks of launch. Is that accurate?**

Yes, that matches what Smartsheet reported. Within 2.5 weeks of the company-wide launch of Claude Enterprise, 49% of the employee base was actively using the platform.

Smartsheet launched Claude Enterprise on the same day as its fiscal year kickoff, and 272 employees completed training on Day 1. Claude Enterprise was the part of Smartsheet's early 2026 deployment meant for every employee, alongside Claude Code for the engineering team and a conversational AI layer for customers.